**Q: My Zoom bot's transcripts look off, and I'd love to inspect what it actually captured. Is there a simple way to dump the audio to disk?**

The example in the Zoom plugin's Linux transcription bot guide (anthropics/knowledge-work-plugins) includes an optional debugging aid for this. Its audio delegate, `TranscriptionAudioDelegate`, keeps a `std::ofstream` named `debug_file` and saves the raw meeting audio to `meeting_audio.pcm`. The file is opened in binary mode in the constructor, receives each mixed-audio buffer, and is closed in the destructor.

```cpp
// constructor
debug_file.open("meeting_audio.pcm", std::ios::binary);

// in onMixedAudioRawDataReceived
if (debug_file.is_open()) {
    debug_file.write(buffer, buffer_len);
}

// destructor
if (debug_file.is_open()) {
    debug_file.close();
}
```

Only mixed audio is written; the per-user callback in the example saves nothing.